Planning to halve the bill of an unattended agent on Claude Platform by batching it requires one check first: how the agent runs. Evaluation runs, backfills and scheduled jobs sent as Claude API batch requests receive 50% off every token. One way of running agents has no access to batch processing, and so no access to that discount, however little anyone is waiting on the output. The exception is a Claude Managed Agents session.